Because an Anthropic webhook endpoint hears about every session in its workspace, the quickstart that bridges Linear and Claude Managed Agents offers two ways to cut unrelated traffic. One is for production: consider giving the bridge a dedicated Anthropic workspace, which leaves no unrelated sessions to throw away. The other is to avoid the "All events" option and pick just the needed types, which the setup guide lists as `session.status_idled` and `session.status_terminated`.